**Q: How do I mark my C# methods as something the model can call through MCP? I'm not sure what the right word is.**

The term is tools: functions that the LLM can call, with user approval. In the C# Model Context Protocol (MCP) SDK you define them with attributes. Put `[McpServerToolType]` on the class and `[McpServerTool, Description("...")]` on each method:

```csharp
using ModelContextProtocol.Server;
using System.ComponentModel;

[McpServerToolType]
public static class WeatherTools
{
    [McpServerTool, Description("Get weather alerts for a US state code.")]
    public static async Task<string> GetAlerts(
        HttpClient client,
        [Description("The US state code to get alerts for.")] string state)
    {
        // handler body
    }
}
```

The file needs both imports shown, `ModelContextProtocol.Server` and `System.ComponentModel`.